**One Claude usage bundle per month, or can I buy several?**

*I picked up a $250 bundle earlier this month and now I want more. I thought it was limited to a single purchase each month.*

You can buy again. There is no one-per-month rule for Claude usage bundles, the discounted packs of pre-purchased usage credits. You may purchase as many as you like until their combined value reaches your monthly limit, which is $2000 for Pro, Max, and Ultra plans and $3000 for Team plans. On an individual plan, your $250 bundle leaves $1750 in value still available this month, so adding a $1000 bundle or several smaller ones fits under the cap.